**Checking AWS setup for Claude Code on Bedrock**

Credential problems with Claude Code on Bedrock are ordinary AWS CLI problems, because Claude Code relies on the providers' standard SDKs for both Bedrock and Vertex. Two things need verifying on the AWS side. The command `aws sts get-caller-identity` should succeed, and the `AWS_REGION` variable should name a region in which the model is enabled. These checks address the Claude Code error "Could not load credentials".